Linked organizations in a Claude Enterprise tenant come in two kinds: claude.ai organizations, where users chat and store content, and Claude Console organizations, where users manage Claude API workloads. All of them sit under one parent organization, the top-level container that centralizes identity. When a Compliance API key covers that parent, the directory endpoints return organizations, users, roles, and groups from every linked organization, whichever kind it is.